**I assumed the Compliance API only logs an auto-connect issuer registration when it works. Our admin tried one, backed out, and I see nothing. Is that consistent?**

The assumption is off, though the empty result is expected. The activity `mcp_server_managed_auth_issuer_registered` in `GET /v1/compliance/activities` records an administrator asking an MCP server's authorization server to trust an identity issuer for enterprise managed authorization (auto-connect). It is written whether the server accepted, refused or gave no clear answer, so failures do appear. What usually goes unrecorded is an attempt that ended before Claude tried to send the request, for example because the administrator declined at the authorization server's sign-in page. Most such attempts leave no activity. Rarely, an attempt that got further may also go unrecorded, so a missing record doesn't prove that no request was made.